A QA engineer keeps two copies of an automation agent, one that calls Anthropic directly and one that runs through the company's Amazon account. Both were written for Claude Haiku 4.5, and both began failing with a 400 error as soon as he pointed them at the newer small model.

Both copies still send `computer_20250124`, which returns a 400 error on Claude Haiku 5.5. The replacement that Anthropic names depends on the platform:

- On the Claude API and Google Cloud, use `computer_toolset_20260801`.
- On Amazon Bedrock, use `computer_20251124`.

The fix is therefore different for each copy. In the version that calls the Claude API, he replaces `computer_20250124` with `computer_toolset_20260801`. In the version that runs on Amazon Bedrock, he replaces it with `computer_20251124`.